After each approval, Lena's script posts a note in her software company's team chat. The note shows only a cryptic ID, and colleagues keep asking which tool was switched on in Claude.

The response of the Admin API's Approve Connector Request endpoint (`POST /v1/organizations/connector_requests/{directory_connector_id}/approve`) includes a `directory_connector` object that describes the directory connector members asked for. It has the fields `id`, `description`, `directory_url`, `name`, `url` and `type`, shown here with placeholder values:

```json
"directory_connector": {
  "id": "id",
  "description": "description",
  "directory_url": "directory_url",
  "name": "name",
  "type": "directory_connector",
  "url": "url"
}
```

Lena can print `name` and `description` in the note. The endpoint is part of the beta Connectors API (`anthropic-beta: ce-connectors-2026-09-16`), which serves Claude Enterprise organizations only and excludes those with HIPAA readiness enabled.